Registering, activating, and attaching a bucket through an API is possible for Enterprise Frontier Safeguards (EFS, in beta) customer-owned storage on Claude Platform, and the Admin API handles those actions. The setup file still has to be obtained in the Claude Console. The other route is to create the bucket along with its key and roles and then connect them using the Claude Console.